The `agent.yaml` templates planned for the `managed-agents/` directory of Anthropic's anthropics/healthcare GitHub repository (Claude for Healthcare) are meant to carry the same skills as the repository's plugins. What differs is where those skills run: behind a customer's workflow engine instead of in an interactive Claude Code session. The templates would target the Managed Agents API (`/v1/agents`), and the directory is a placeholder that holds none yet.